Some needs raised in a founder interview produce no API call on launch day under the launch-your-agent skill's primitive map for Claude Managed Agents. Compliance or residency requirements point to a self-hosted sandbox. Memory that is expected to grow messy points to Dreams. Event-driven runs or unattended monitoring point to webhooks, to which the founder's backend subscribes. All three appear in the Next-directions column of the overview page, which is what the skill means by "deferred", and each is written up as a NEXT-DIRECTIONS entry.